Credentials that belong to individual users can be registered at the point where a Claude Managed Agents session is created. This suits a developer whose product starts agent sessions for several people, each with credentials of their own. The Managed Agents feature that handles this kind of authentication is called vaults. Like the rest of the Managed Agents API on Claude Platform, it sits within a product that is in beta.